Different jobs in a patent-search assistant run on different Claude models, and law firms will soon pay for their own usage. The lead engineer needs to check that each model in the config can be billed to a customer.

Linked billing, in beta on the Claude API, lets customers link their organizations and pay for requests. It supports these models:

- Fable: `claude-fable-5-2`, `claude-fable-5-1`, `claude-fable-5`
- Mythos: `claude-mythos-5-2`, `claude-mythos-5-1`, `claude-mythos-5`, `claude-mythos-preview`
- Opus: `claude-opus-5-6`, `claude-opus-5-5`, `claude-opus-5`, `claude-opus-4-8`, `claude-opus-4-7`, `claude-opus-4-6`, `claude-opus-4-5-20251101`
- Sonnet: `claude-sonnet-5-6`, `claude-sonnet-5-5`, `claude-sonnet-5`, `claude-sonnet-4-6`
- Haiku: `claude-haiku-5-5`, `claude-haiku-4-5-20251001`

The engineer can compare each model ID in the config against these 20 and move any customer-billed job onto a listed model. Requests that send `billing_policy` also need the beta header `user-profiles-billing-2026-10-01`.